**Why is `/design-sync` in Claude Code telling me something is closing? I assumed claude.ai/design was here to stay.**

The notice is accurate, and it concerns standalone Claude Design, the product at claude.ai/design. Claude Code 2.1.302 (October 16, 2026) added a notice to two commands, `/design-sync` and `/design-login`, saying that standalone Claude Design closes by December 14, 2026.

Note the wording: the notice said it closes "by" that date, so December 14, 2026 marks the outer limit. The notice was added to both commands, so it could appear when you ran `/design-login` as well as when you ran `/design-sync`.